"We run everything on Google Cloud and don't manage encryption keys ourselves. Is that a dealbreaker?" The question comes from a grocery chain evaluating a menu-planning assistant built on Claude. The chain wants the safety records from its traffic to land in storage that it owns, and the assistant's developer had assumed that this meant AWS plus a customer-managed key.

Neither assumption holds. With Enterprise Frontier Safeguards (EFS) on Claude Platform, a vendor's customer can hold their own bucket in either Amazon S3 or Google Cloud Storage, so a Google Cloud Storage bucket in the chain's account qualifies. A key of the customer's own is optional, so the chain can supply only the bucket. The developer links a workspace to the chain alone, attaches the chain's bucket, and attaches a key only if the chain chooses to hold one.